**Q: I thought Claude's reasoning would just be mixed into the answer text. Where does it actually show up in a Messages API response?**

Claude keeps that work apart from the answer. A response carries it in two kinds of block: thinking blocks and redacted thinking blocks, with summaries and signatures.

By default, the response leaves out the text of the thinking. Setting `display` to `"summarized"` fills each thinking block with a readable summary, at the same cost. With the Python SDK:

```python
client = anthropic.Anthropic()

response = client.messages.create(
    model="claude-opus-5-6",
    max_tokens=16000,
    thinking={"type": "adaptive", "display": "summarized"},
    messages=[{"role": "user", "content": "Is 391 a prime number?"}],
)

for block in response.content:
    if block.type == "thinking":
        print(block.thinking)
```

When you continue the conversation, add the whole response to `messages` and leave the blocks unchanged, including empty ones.